**Q: What are the consequences of the PHI confirmation during EFS setup? Is it a formality I can change later?**

Treat it as a lasting decision. When you set up to offer Enterprise Frontier Safeguards (EFS) on Claude Platform, an organization that processes protected health information (PHI) doesn't get EFS. Confirming in the Verification Portal (portal.anthropic.com) that an organization doesn't process PHI rules out HIPAA readiness for that organization, and this is among the portal choices that are hard or impossible to reverse. When customers' traffic includes PHI, plan how to split that traffic off before you accept the EFS terms. A company with both a Business Associate Agreement and Legacy Zero Data Retention shouldn't make the confirmation for its current organization at all.